**We show users a "Try another model" button after a refusal. Does it matter how long they take to click it?**

It matters. With Resumable Messages, a beta feature of the Claude API (header `resumption-2026-10-08`), the retry on another model has to be sent within 5 minutes. A user who walks away and clicks ten minutes later has missed the window, so expire the button in time or retry automatically.

For the retry itself, read the token from `stop_details.resumption.token` in the refused response and copy it into the `resumption.token` field of the new request. A token is present when `stop_details.resumption.type` is `available_on_other_model`, so show the button only in that case.